Your application writes no confirmation message when a tab operation succeeds in the Claude API's browser use tool. It returns a single `browser_state` block describing the open tabs, adds neither text nor image, and lets the API produce the wording Claude sees. A failed tab operation is where you do write text: describe the error, mark the result `is_error: true`, and leave the `browser_state` block out. These result shapes apply to four member tools: `list_tabs`, `new_tab`, `close_tab`, and `switch_tab`.